**Three groups of Claude models: a textbook view of thinking types**

Claude Platform offers two thinking types, and its models fall into three groups by which ones they accept. Extended thinking, requested with type `"enabled"`, gives Claude a fixed budget through `budget_tokens`. It is deprecated and serves earlier models where the other type, adaptive thinking, isn't available. The API reference describes its request fields as `thinking_config_enabled` on `messages`.

The first group has extended thinking alone. Claude Opus 4.5 and Claude Haiku 4.5 lack adaptive thinking, so a fixed budget is their only way to think. The same holds for Claude Sonnet 4.5, Claude Opus 4.1, Claude Opus 4 and Claude Sonnet 4, on the platforms that still serve them.

Models in the second group take either type. They are Claude Mythos Preview, Claude Opus 4.6 and Claude Sonnet 4.6, and on the latter two extended thinking carries a deprecation mark.

The third group consists of models without extended thinking. Sending them `"enabled"` produces a 400 error.

Effort, a separate setting, cuts across the first two groups. All three models of the second group support it. The first group is split: Claude Opus 4.5 supports effort and applies it together with the budget, whereas Claude Haiku 4.5 has no effort support.

These divisions shape migration, whose destination is adaptive thinking combined with effort. A request to Claude Sonnet 4.6 can make that move on the same model. A request to Claude Haiku 4.5 can't, because that model has neither feature. What stays the same in a move is the handling of blocks, display, streaming and billing, for which both thinking types follow one set of rules.